Paula Vásquez-Henríquez, creator of the teaching IDE Maieutic and third-place winner of the Built with Opus 4.7 hackathon, was contacted after the event by researchers at the University of Houston about co-authoring a paper. As of Anthropic's June 15, 2026 article, she was putting her prize credits toward developing the tool further. She said hackathon week showed her that the gap between understanding a problem and shipping a tool for it has collapsed. Her advice to other builders was "Think before you build."